Between site visits, a landscape architect dictates notes into Claude Desktop. On other days she wants a spoken conversation in voice mode instead, and she would rather not pick her input style again every time she reaches for the microphone.

Claude Desktop v1.25927.0, released on 2026-08-04, addressed this in the composer, the box where messages are written. It added a chevron next to the composer's microphone button. The chevron switches between dictation and voice mode, and the app keeps whichever she chooses. The same release changed the microphone itself: clicking it started dictation right away. On that version, she clicks the microphone to begin dictating her notes, and she uses the chevron beside it when she wants to move between dictation and voice mode.